Compaction on demand is a beta Claude API feature in which the application requests a server-written summary of older turns and swaps it into the history. It is the recommended kind of compaction wherever it is available, but it has a limit: it is not available with message threads. An application built on threads cannot use it.